**Decision guide: time buckets and row order for Claude cost reports**

Get Cost By Dimension (`GET /v1/organizations/analytics/cost`) is a beta Claude API endpoint that requires the `anthropic-beta` value `analytics-usage-cost-2026-08-24` and either a `read:analytics` key or an Admin API key. It returns a 400 error to organizations with HIPAA readiness enabled. Two choices set the shape of its output.

**Do you want totals or a trend?**

- *Totals for the period:* leave `time_bucket_width` out. Every row then aggregates the requested range, after `starting_at` and `ending_at` are each rounded down to the hour. A request for 09:20 to 17:45 is reported as 09:00 to 17:00.
- *A trend:* set `time_bucket_width` to `1d`, `1h` or `1m`. You get a row per bucket and dimension combination with usage, stamped with the bucket's own bounds. `ending_at` is now required, and buckets count toward `limit`, the page size.
- *A minute-level look at a spike:* use `1m` and keep the window short. The range may cover 24 hours at most, and only 6 hours if `group_by[]` contains `claude_project_id` or a tag.

**Which number should rank the rows?**

- `order_by=amount`, the default, ranks by the post-discount, pre-credit cost.
- `order_by=list_amount` ranks by the pre-discount list price.
- `order_by=time` sorts by bucket and has an effect only when a bucket width is set.

The `order` parameter sets the direction. It defaults to `desc`, which puts the largest value of the chosen metric first; `asc` reverses that. To find the cheapest workspaces at list price over a week, omit the bucket width and send `group_by[]=workspace_id&order_by=list_amount&order=asc`.